**An `action` parameter for consolidating custom tools**

An `action` parameter lets one custom tool stand in for several related ones in Claude Managed Agents (beta). Instead of defining `create_pr`, `review_pr`, and `merge_pr` separately, group them into a single tool and let `action` select the operation. Having fewer, more capable tools reduces selection ambiguity, and it makes the tool surface easier for Claude to navigate.